**`stderr`: the default destination of bash tool audit logs**

`stderr` is where audit records land when a Python application implementing the Claude API bash tool (`bash_20250124`) configures logging like this:

```python
logging.basicConfig(level=logging.INFO, format="%(asctime)s %(message)s")
```

To keep the records, point them at a file or at your logging pipeline. Each entry should also carry whatever links it to the request in your application. Two useful links are the end user and the `tool_use_id`, the identifier that matches a `tool_result` to the `tool_use` block in which Claude requested the command.